An event planner needs to show a floor plan to a caterer without handing over a copy, and she also needs the caterer to send back a menu proposal. Her files live in Voltn, a European file sharing and collaboration platform, and the Voltn connector for Claude handles both directions. It can create share links with precise permissions: preview only, download, a password, and an expiration. It can also send files by email. For incoming material, it can request files from third parties through deposit links. She can ask Claude for a preview-only link to the floor plan, protected by a password and set to expire, and then for a deposit link to collect the menu.